Securing the workspace login alone falls short for Specialized Access in Anthropic's Cyber Verification Program. Besides every account able to sign in to the granted workspace or hold its credentials, phishing-resistant protection has to reach the identity-provider accounts of Approved Users (the people approved under the grant) and any AWS, Google Cloud, or Azure identity that can call the model. It also has to cover administrative access to whatever issues or stores model credentials, and any virtual desktop or enclave used to meet the requirements. All of this is due from the moment of access, under the Multi-Factor Authentication requirement.